Two third-party packages are installed for a project built on the Zoom Meeting SDK for Windows in the quick start of the partner-built Zoom plugin's `zoom-meeting-sdk-windows` skill: jsoncpp and curl. They come from these commands:

```powershell
.\vcpkg install jsoncpp:x64-windows
.\vcpkg install curl:x64-windows
```

The tool that runs them is vcpkg, which has to be set up first. That means cloning `https://github.com/Microsoft/vcpkg.git` into `C:\vcpkg`, changing into that folder, and running `.\bootstrap-vcpkg.bat` followed by `.\vcpkg integrate install`.